**Q: Mute and unmute don't work right after I join a session. Zoom Video SDK, Windows, C++. Why?**

Your code is most likely trying to control audio before the audio is connected. That is the cause given for "Cannot mute/unmute" in the Video SDK Windows troubleshooting guide of the partner-built Zoom plugin for Claude, in the `anthropics/knowledge-work-plugins` repository. Wait for the `onUserAudioStatusChanged` callback on your delegate (the class that receives SDK events), and check the user's audio status there before you touch mute:

```cpp
void onUserAudioStatusChanged(...) override {
    if (user->getAudioStatus().isAudioConnected) {
        // Now safe to mute/unmute
    }
}
```

Only once `user->getAudioStatus().isAudioConnected` is true is it safe to mute or unmute.